Before automating anything, Helen wants a quick terminal check that she can see her organization's federation rules. She has an Admin API key exported in her shell and plans to paste a command and run it.

The Claude API's List Federation Rules endpoint, in the beta organization API, can be called with this curl command:

```bash
curl https://api.anthropic.com/v1/organizations/federation_rules \
    -H 'anthropic-version: 2026-10-21' \
    -H "Authorization: Bearer $ANTHROPIC_API_KEY"
```

The variable name can mislead. Although it reads `ANTHROPIC_API_KEY`, the value sent as the bearer must be an OAuth access token with the `org:admin` scope, because Admin API keys are not accepted on this endpoint. Helen gets a suitable token from `ant auth login --scope org:admin` or from a workload identity federation rule, places it in the variable, and then runs the command.